**Q: My mod caches its rules in `system` and that works on my API key. On our Amazon Bedrock setup it keeps missing. Why would the provider matter?**

Claude Code begins the system prompt of a `$.model.complete` request with an attribution block, whose fingerprint comes from the start of the user message. The `api.anthropic.com` endpoint strips that block before caching. Other endpoints receive it as part of the prompt, so a cache breakpoint in `system` can miss when `prompt` starts differently.

Through Amazon Bedrock, Claude Platform on AWS, Google Cloud's Agent Platform, Microsoft Foundry, or an LLM gateway, move the static content to the start of `prompt` and set the breakpoint there (Claude Code v2.1.292 or later):

```javascript
prompt: [{ text: RULES, cache: true }, { text: e.args }]
```

`RULES` is your static string, and `e.args` is the changing command text.